**Q: We've got a Priority Tier commitment and run Claude Sonnet 4.6 on it. It carries over when we upgrade to Claude Sonnet 5.6, I hope?**

It does not, because Claude Sonnet 5.6 has no Priority Tier support. Anyone holding a commitment needs to plan capacity for Claude Sonnet 5.6 traffic without counting on it. This is among the migration changes that can affect an application even when every request succeeds, so successful test calls are no sign that Priority Tier is in effect. It belongs on the checklist for moves from Claude Sonnet 4.6, Claude Sonnet 4.5, Claude Sonnet 4 and Claude Haiku 4.5.